**Minimal config to enable code execution in Python?**

Messages API, Python. What's the least I need to add so Claude can run code?

**Answer:** One entry in the `tools` list of your request. Code execution is the tool that lets Claude run the Python it writes in a container on Anthropic's side, and its entry has just a `type` and a `name`:

```python
TOOLS = [{"type": "code_execution_20260120", "name": "code_execution"}]
```

Here the list is kept in a constant named `TOOLS`, and the request passes it as `tools=TOOLS`. The date that ends the `type` value is the tool's version. Check Anthropic's Tool reference for the current versions and copy the `type` value from there.